**When a session's cap can and cannot be set**

A session that began with no spend cap cannot gain one later, and a session whose cap was removed cannot get it back; Claude Managed Agents answers both attempts with status 400. Changing an existing cap is allowed, provided the new figure is strictly above what the session has consumed at public list rates. A figure at or below that cost also draws a 400, with the message `budget.max_list_cost must be greater than the session's consumed list cost`. These rules govern the beta session budget.